The Python MCP Server Implementation Guide, kept at `skills/mcp-builder/reference/python_mcp_server.md` in Anthropic's `anthropics/skills` repository, contains one complete example server built with FastMCP, the high-level framework in the official MCP Python SDK. The file is arranged in a fixed sequence: imports, server creation, constants, enums, Pydantic input models, shared utility functions, tool definitions, and a closing entry point. The service named "Example" and its API URL are placeholders.

```python
# Initialize the MCP server
mcp = FastMCP("example_mcp")

# Constants
API_BASE_URL = "https://api.example.com/v1"

# Enums, Pydantic models, shared utilities, tool definitions follow

if __name__ == "__main__":
    mcp.run()
```